**Could we delete our Linked billing app and recreate it to get a clean setup? I'd expect customers' links and limits to move over, since it's the same organization.**

They don't move over. In Linked billing, part of the Claude Platform OAuth beta, a deleted app is gone for good, and offering Linked billing again means creating a new app that each customer has to link. The replacement gets a different client ID. It also begins in testing, the stage where only the test users you name can link their organizations. The monthly spend caps that customers set on the old app, which limit what you can bill them, aren't carried to the new one. Weigh that relinking work before you delete.